**Q: So Attention is basically a thin wrapper, and Claude handles the agents and integrations too?**

No. Attention built those parts of its AI sales platform itself: the agent architecture, the orchestration logic, the CRM integrations, and a routing system that connects across 200+ integrations. Claude's role is to serve as the reasoning engine within that architecture. When information has to move from a sales call to another team, for instance, Claude interprets the conversation and Attention's platform routes the result.

Stewart White, VP of Growth at Attention, described the split in Anthropic's case study: "Attention built a powerful AI sales platform," he said, "and Claude's reasoning capabilities are what make the intelligence layer exceptional."